Suppose several services create Zoom meetings at the same time, or a team cannot tolerate a missed webhook event. Perhaps events must be processed durably, or the system has to keep running in a degraded but safe mode while Zoom or the network is unstable. For each of these four conditions, the Zoom plugin in Anthropic's knowledge-work-plugins GitHub repository points to the same design, its High-Volume Meeting Platform use case.